# Questions from someone who has sent a Claude gift subscription

**My friend says that nothing arrived. What should we do?**
Ask your friend to check their spam or junk folder. If the redemption email isn't there, the next step is yours: confirm the email address you used for them, or resend the gift link.

**I sent the gift to my friend's work address, but their Claude account is under a personal one. Is the gift wasted?**
No, it is still usable. A Claude gift subscription is not tied to the address that received it, and any Claude account can redeem it. Your friend can sign in with the personal account and claim the gift there.

**How long does the recipient have?**
The gift expires 365 days after the purchase date. The clock therefore runs from the day you bought it. If you buy a gift well before the occasion it is meant for, part of that period will already have passed when your friend receives it.

**Two of us each bought a gift for the same person. Can they combine them?**
They can't be combined. It isn't possible to redeem more than one Claude gift at a time, and redemptions cannot be stacked.

**What is worth telling the recipient?**
A short note can cover four points: the purchase date from which the 365 days are counted, the spam or junk folder as the first place to look for a missing email, the freedom to use any Claude account, and the limit of one gift at a time.